Section 10.1.11, "Publication and Data Sharing Policy," in the template of Anthropic's clinical-trial-protocol skill is where a protocol describes its publication and authorship policies. As an illustration, the template suggests that a study with multiple investigators might state that an Executive Committee will be responsible for developing publication procedures and resolving authorship issues. If details of the publication policy will be described in the study's Manual of Procedures (MOP), the protocol should refer to it there.